**Q: Telemetry is definitely on for Claude Code, I've checked twice, yet Prometheus still has no data. Where else could it be breaking?**

Look at the collection stack. For this situation, the troubleshooting guide in Anthropic's claude-code-monitoring-guide repository gives three checks. First, see whether the Docker containers are running:

```bash
docker-compose ps
```

Second, verify that Prometheus can reach the OTEL (OpenTelemetry) collector, using a request to port 8888:

```bash
curl http://localhost:8888/metrics
```

Third, check for firewall issues blocking port 4317. That is the same port the guide uses when it tests whether the OTLP endpoint is accessible with `curl -v http://localhost:4317`.